**For jq users: what carries over to `ant --transform` and what does not**

Developers who pipe `curl` into jq will find field extraction built into `ant`, the Anthropic CLI for the Claude API. Some habits transfer directly and some need adjusting.

*Different: the expression language.* `--transform` takes a GJSON path, not a jq filter, and applies it to the response.

*Same: raw strings.* `-r`, or `--raw-output`, follows jq's meaning. When the transformed result is a string, it prints without quotes, so `--transform id -r` is the pairing for putting one value into a shell variable.

*Different: the starting point on lists.* With jq you begin at the top of the document and iterate. On an `ant` list endpoint the path is already evaluated once per item:

```sh
ant beta:agents list --transform '{id,name,model}' --format jsonl
```

Here `{id,name,model}` describes a single agent (agents are a beta resource). To have the path address the whole page, switch to `--format raw`.

*Different: errors have their own path.* A failed call's response is filtered with `--transform-error`. The `-r` flag removes quotes from a string selected that way starting with `ant` 2.7.0.

*Worth knowing: which format to parse.* Scripts that consume lists or streams should ask for `jsonl`, as above. The `yaml` form is an unstable target across versions, since `ant` 2.17.0 turns it into one YAML list. YAML still has a job for people: to see a live `stream`'s events at the moment they arrive, use `--format yaml` and leave `-r` off.